A workflow engineer has two agents in production. One finds and confirms ledger mismatches, and the other handles the monthly close. She wants confirmed mismatches to flow from the first into the second without anyone retyping them.

The GL Reconciler managed-agent template in Anthropic's anthropics/financial-services repository does this with a handoff. To feed verified breaks into Month-End Closer, the GL Reconciler orchestrator emits a `handoff_request` for `month-end-closer` in its final output. A component outside the agent then routes that request as a new steering event, a message that directs an agent's session. The router can be `scripts/orchestrate.py` or the deployer's own Temporal or Airflow worker. If the engineer uses her own worker, `scripts/orchestrate.py` is still worth reading, since it shows the allowlist and payload-validation pattern for the handoff.